**Could someone show the whole Python sequence, from a rubric file on disk to an agent working on it, in Claude Managed Agents?**

It takes three calls in the Python SDK: upload the rubric, create the session, and send the outcome event. Outcomes in Claude Managed Agents are in beta. The `agent` and `environment` objects below must already exist, because both are created separately from the session.

```python
from pathlib import Path
from anthropic import Anthropic

client = Anthropic()

rubric = client.files.upload(file=Path("/tmp/rubric.md"))

session = client.beta.sessions.create(
    agent=agent.id,
    environment_id=environment.id,
    title="Financial analysis on Costco",
)

client.beta.sessions.events.send(
    session_id=session.id,
    events=[
        {
            "type": "user.define_outcome",
            "description": "Build a DCF model for Costco in .xlsx",
            "rubric": {"type": "file", "file_id": rubric.id},
            "max_iterations": 5,
        }
    ],
)
```

The uploaded file's ID links the markdown rubric to the outcome, and the agent starts once the event arrives.